A refused bucket activation that follows the deletion of a customer's user profile calls for a new registration. On Claude Platform, a platform offering Enterprise Frontier Safeguards (EFS) first removes the existing registration for that bucket. The second registration uses two new inputs: the user profile that the customer has now, and a different bucket name. As the last step, the platform passes its customer the newly produced file and commands, which come from **Finish setup**.